**Supplying a secret when the identity provider demands one**

Some identity providers reject token requests from Claude Desktop unless the client secret is included. For a managed MCP server set to **Bring your own client**, the right field depends on the provider. With Box, or any other provider, install a script on each device that prints the secret and enter its full path in **Client secret helper script**. With a Google OAuth client of the **Desktop app** type, the `GOCSPX-` secret can instead go directly into **Client secret**. The two are alternatives that shouldn't be combined, and the script takes precedence in a configuration file that contains both.